# Decision guide: which optional field fits the need?

Tool definitions in the Claude API beta Messages endpoint (`POST /v1/messages`) carry optional fields that differ from tool to tool. The cases below match a need to a field and to the tool version that has it.

**Long files should not be shown whole.** Use the text editor tool `text_editor_20250728`, named `str_replace_based_edit_tool`, and give `max_characters` a number of 1 or more. Viewing a file then displays at most that many characters. When the whole file is wanted, omit the field, since full display is the default.

**Search results should suit where the user is.** Add the `user_location` object to the web search tool `web_search_20250305`. It describes the user's location and serves to provide more relevant results.

**Fetchable URLs should come from certain origins only.** Set `url_sources` on the web fetch tool `web_fetch_20250910`. Its optional keys are `client_tool_results`, `server_tool_results` and `user_input`. If all sources are acceptable, leave `url_sources` off, because omission means that every source contributes.

**The tool's callers should be listed.** Fill in `allowed_callers`, which `text_editor_20250728`, `web_search_20250305`, `web_fetch_20250910` and `web_search_20260209` all accept. Valid entries are `"direct"`, `"code_execution_20250825"`, `"code_execution_20260120"` and `"code_execution_20260521"`.

This text editor definition applies the first and last cases together:

```json
{
  "type": "text_editor_20250728",
  "name": "str_replace_based_edit_tool",
  "max_characters": 2000,
  "allowed_callers": ["direct"]
}
```